**New here. Claude reaches our billing service from Slack with a token in an HTTP header, and the token just changed. What do I send to replace it?**

That setup is a `bearer` credential on a Claude Tag Bundle. Update it with a new `auth` object through the Claude Tag API, which is in beta for Claude Enterprise organizations only. In Python:

```python
import os
import anthropic

client = anthropic.Anthropic()

secret = os.environ["NEW_BILLING_API_KEY"]

credential = client.beta.organization.claude_tag.bundles.credentials.update(
    "apc_01SvpyRQK3nN6eH9uhRA7n1q",
    bundle_id="capp_011CZkZjLP1cWxj5EtMmdgbq",
    auth={
        "type": "bearer",
        "headers": [{"name": "Authorization", "value": f"Bearer {secret}"}],
    },
)

print(credential.id)
```

Include every header that the credential needs, because the `headers` list replaces the stored one. Write each header's whole value, including a scheme such as `Bearer`. Before rotating, read the credential and check its hosts and settings, since they apply to the new secret.